**Q: I think the Zoom Video SDK can tell me whether a user's device handles HD, so I don't have to guess. Is there really a call for that?**

There is. The HD Video Resolution guide in the partner-built Zoom plugin (Anthropic's knowledge-work-plugins repository) checks device support with `stream.getVideoCapabilities()`, which it awaits. It then reads two properties from the result: `maxResolution`, logged as the maximum resolution, and `hdSupported`, logged as whether HD is supported.

```javascript
// Check if device supports HD
const capabilities = await stream.getVideoCapabilities();
console.log('Max resolution:', capabilities.maxResolution);
console.log('HD supported:', capabilities.hdSupported);
```

Device support is separate from other conditions in the guide, such as container size and bandwidth.